A product designer has been jotting down which model each of his conversations ended up on, curious whether Claude's automatic choice leans large or small for his kind of work.

He can stop keeping the tally. In an Enterprise organization using Auto, the beta model router that picks a model and effort level for each chat in unified Claude, members have their own view under Settings > Usage. It shows how many of their chats used Auto in the last 30 days and what it picked. Since Auto chooses among Haiku 5.5, Sonnet 5.5, and Opus 5.5, he can see where his design chats have landed. The view needs Member analytics to be on, so if he finds nothing about Auto there, that setting is worth checking.